A novelist who also maintains the build scripts for her small publishing site wants to know what her terminal coding assistant will cost if she picks the Fable model, and how much text it can hold at once. She has just updated Claude Code, Anthropic's agentic coding tool.

Claude Code 2.1.257 added Claude Fable 5.1 and made it the default Fable model in that release. Its model ID is `claude-fable-5-1`. It has 1M context, and its price is $10/$50 per Mtok, where Mtok means a million tokens. Cache reads on Claude Fable 5.1 cost $0.25/Mtok. That cache-read figure belongs to Fable 5.1 alone, since the price of a cache read differs by model, so she should not carry it over when she estimates costs for another one.